**Fix tool permissions in the Microsoft 365 connector**

**Fix tool permissions** opens when the **Test permissions** check for Claude's Microsoft 365 connector, available on Team and Enterprise plans, finds tools that lack Microsoft permissions. If it doesn't open by itself, select **Review errors**. There, keep the tools the organization wants and set the others to **Blocked**, which stops Claude from using them for any member. Then select **Continue**. When every one of the tools has been blocked, select **Done** instead.